# Decision guide: attaching an encryption key with the Anthropic Terraform provider

An `anthropic_external_key` resource represents an encryption key that you can attach to an Anthropic workspace. Settle three questions before you attach one.

**Is this the key that the workspace should keep?**
Attachment is one-way: the key can be neither detached nor replaced. The key resource also locks in part, since its `provider_config` can't change once any workspace uses it. The route to a different key is a new workspace created with that key.

**Does Anthropic have access to the key?**
Grant that access first. It has to be in place before the key is attached.

**Which platform does your provider block use?**
That platform selects the procedure. The place where the key is stored doesn't.

| Provider block's platform | First step | How the key is checked | How it is attached |
|---|---|---|---|
| Claude API | Apply `anthropic_external_key` on its own | You validate the key after that apply | Set `external_key_id` on the `anthropic_workspace` |
| Claude Platform on AWS | Declare `anthropic_external_key` | Attaching checks the key | Set `external_key_id` on an `anthropic_workspace` |
| Claude Models on Google Cloud (Anthropic managed) | Apply `anthropic_external_key` | You verify the key in the Claude Console | Attach it in the Claude Console |

The first two rows share an argument and differ in sequence. On the Claude API, validation sits between applying the key and setting `external_key_id`, while on Claude Platform on AWS the check is part of attaching. The third row finishes outside Terraform, with verification and attachment both done in the Claude Console.